**The Claude Cowork prompt for opening a role**

The recommended prompt for a new-role intake in Claude Cowork has Cowork interview the hiring manager first and write the spec second. It is copied into Cowork with a working folder set that holds the role spec template and leveling guide, and it works with or without the Human Resources plugin.

```
I'm opening a new role on my team. Walk me through the intake: what this person will own, the must-have versus nice-to-have skills, the level and reporting line, and what good looks like at 90 days. Push back where I'm vague. Then write the role spec in our standard format and list what's still open for the recruiter.
```